**Is GPLv3 the final word, or can the license be rewritten later?**

It can be revised. Section 14 of the GNU General Public License v3.0, titled "Revised Versions of this License", says the Free Software Foundation may publish revised and/or new versions of the license from time to time. Every version receives its own distinguishing version number. The text also describes how far such versions may depart from GPLv3: they "will be similar in spirit to the present version, but may differ in detail to address new problems or concerns." This clause appears in the GPLv3 text that Anthropic's anthropics/skills repository reproduces in THIRD_PARTY_NOTICES.md for FFmpeg 7.0.2.